# Reference Card: "Too Much" Errors in the Claude Messages API

A request to `POST /v1/messages` can exceed limits along several separate dimensions. Each has its own value of `error.details.error_code`, and all five below come with HTTP status 400.

| What is too large | Code | Details |
|---|---|---|
| An image's longest side | `image_dimensions_too_large` | One or more images exceed the image size limit. |
| Document text | `document_text_limit_exceeded` | PDFs hold too much text, or cited documents and web search results could be split into too many sentences. |
| JSON structure | `request_json_values_limit_exceeded` | The body holds more JSON values than the limit. |
| The available tools | `available_tools_limit_exceeded` | Tools available after a message exceed a limit on number or size. |
| Tools in a compacted conversation | `compaction_too_many_tool_references` | More distinct tools are referenced than a `compaction` block can record. |

**Fixes.** Oversized images are listed in the error's `paths`; scale each so that neither side exceeds `max_side_length_pixels`, or remove it, then retry. Excess document text calls for sending less text. For JSON values, send fewer, remembering that strings, numbers, booleans, nulls, arrays and objects count at any depth while object keys do not.

**Similar names, different causes.** Other tool and compaction codes, also HTTP 400, have nothing to do with size. `tool_name_conflict` marks a tool made available in `messages` whose name an available tool of another kind or MCP server already holds. `tool_reference_unresolved` marks a tool change or MCP tool listing that points to a tool or MCP server undefined at that position. A compaction request, which summarizes the conversation, gets `compaction_incomplete_turn` if it ends on an unfinished `assistant` turn and `compaction_nothing_to_summarize` if `messages` has no `user` or `assistant` content to summarize or adopt.